# Design note: approving Claude Code tool calls from code when prompts are denied

**Context.** Our automation approves Claude Code tool calls programmatically. We plan to set `permissions.denyInsteadOfPrompting` to `true` (Claude Code v2.1.319 or later), which makes Claude Code refuse a call that would otherwise wait for a person and then continue the turn.

**Reach.** The key covers `-p` runs, interactive terminal sessions, the VS Code extension, local and SSH sessions in the Desktop app, subagents, and agent teams. Engineers who want the behavior for a single non-interactive run can skip the setting and pass `--permission-prompts none` together with `-p`.

**What still runs.** A call proceeds when an allow rule, the session's permission mode, or auto mode's classifier approves it.

**What stops working.** A permission host is code that answers permission prompts in place of a person, namely a `canUseTool` callback or the tool named by `--permission-prompt-tool`. With the setting on, Claude Code consults neither.

**Decision.** Approval logic moves into a `PermissionRequest` hook, which can allow most calls that would otherwise prompt. It can't allow all of them, because some calls are denied before any hook is asked. One example is `rm -rf ~` in `auto` mode when no ask rule covers it.

**Side effects to plan for.**

- MCP servers that send elicitation requests (requests for an answer) will see them cancelled unless we add an `Elicitation` hook that responds.
- In cases where the notice about billed classifier requests would appear as a dialog, Claude Code withholds it and denies the actions that need those requests.